`default_config`, `configs` and `permission_policy` need to be carried over whenever `agent.tools` is replaced through `sessions.update()` in Claude Managed Agents (beta). The first two belong to the built-in toolset entry, and the third is set on each custom tool. Since the new array fully replaces the old one, omitting them makes the policy revert to `always_allow` and turns the web tools back on. This Python toolset entry retains both settings:

```python
{
    "type": "agent_toolset_20260401",
    "default_config": {"permission_policy": {"type": "auto"}},
    "configs": [
        {"name": "web_fetch", "enabled": False},
        {"name": "web_search", "enabled": False},
    ],
}
```